# Forum Thread: "My $25 cap stopped the session almost at once"

**Question.** I use Claude Managed Agents through cURL with the `managed-agents-2026-04-01` beta header. I wanted a $25 limit and sent `"amount": "25"` in the session's `budget`. The work paused very early. What went wrong?

**Accepted answer.** You asked for 25 cents. `max_list_cost.amount` is counted in minor units and sent as an integer string, so $25.00 is `"2500"`. A correct creation call looks like this:

```bash
HEADERS=(
  -H "Content-Type: application/json"
  -H "x-api-key: $ANTHROPIC_API_KEY"
  -H "anthropic-version: 2026-10-21"
  -H "anthropic-beta: managed-agents-2026-04-01"
)

curl -X POST https://api.anthropic.com/v1/sessions \
  "${HEADERS[@]}" \
  -d '{
    "agent": { "type": "agent", "id": "agent_abc123" },
    "environment_id": "env_abc123",
    "async_tools": { "type": "enabled" },
    "budget": {
      "type": "limit",
      "max_list_cost": { "amount": "2500", "currency": "USD" }
    }
  }'
```

The `agent` object here names an existing agent and omits `version`. The limit is hard, measured at list prices, and available in USD only.

**Follow-up.** Do I have to start a new session?

**Reply.** No, because yours was created with a budget, and an existing cap can be changed. POST the identical `budget` structure, with `"2500"`, to `/v1/sessions/$SESSION_ID`. An accepted update resumes the work paused at `budget_reached`.

**Follow-up.** Suppose I make the opposite slip and set it too high?

**Reply.** Lowering works as well as raising. The single constraint is that the new `max_list_cost` must be above the list cost that the session has consumed. Avoid `{"budget": null}` as a fix, since a removed budget can never be re-added.